Write tools in Claude's Microsoft 365 connector let Claude change Microsoft 365 data, and they work only after a Microsoft Entra admin grants write scopes. With them turned on, Claude can send email, manage drafts and calendar events, update mailbox settings, and create and update files in OneDrive and SharePoint. In Teams it can post or reply in a channel, send a chat message, or start a new chat. Everything stays within each member's existing Microsoft 365 permissions, and Claude can't change Teams settings or permissions. Without write tools, the connector is read-only.